**The last component to touch a request matters**

Between your code and the Claude API, a model router is able to alter the system prompt, the tool list or earlier messages. Preserved-thinking models such as Claude Haiku 5.5 lose the reasoning that follows such an edit, or the request fails. A recording made upstream of the router would not show the change. Record on the outbound side of any router, gateway or proxy in the path. The general preference is HTTP-layer capture wherever it is feasible, through a logging transport, a proxy or a hook in the SDK.